The kind of file decides which converter an agent picks in a `cloud` environment of Claude Managed Agents (beta). An Office document goes to headless LibreOffice, and general document conversion goes to `pandoc`. A picture that needs changing or inspecting is work for `convert` or `identify`, both part of ImageMagick. A sound recording or a video clip is handled by `ffmpeg`. None of them has to be installed in the Anthropic-managed sandbox.